**Workspace attachment and what it does to profile deletion**

Workspace attachment, made by setting `user_profile_id` in Create Workspace or Update Workspace, ties a Claude Platform workspace to one end customer's user profile. Besides requiring that profile's ID on every inference request through the workspace, it changes how the profile can be removed. Deletion becomes possible only once the workspace has been archived. Archiving can't be undone, so deleting an attached profile means giving up the workspace for good.